**Q: I'm new to building on a HIPAA-ready API organization. Apart from sending messages, which Anthropic API features fall under the BAA? I need to count tokens and list models.**

Both of your needs are included. On a HIPAA-ready API organization, the Token Counting API and the Models API are covered as Eligible Services under Anthropic's Business Associate Agreement (BAA), along with the Org Management API, the Compliance API and Computer Use. Check when your agreement was accepted, because this coverage applies under versions of the BAA accepted after 4/1/26. Not every API feature is covered, so don't assume that coverage of these five extends to others.